A biologist analyzes lab results with Python scripts in VS Code and keeps her packages in a virtual environment, an isolated Python setup for one project. She is concerned that her AI assistant's commands might run against a different Python than the one her project uses.

Claude Code 2.1.21 added automatic Python virtual environment activation in VS Code. Its purpose is to ensure that `python` and `pip` commands use the correct interpreter. The activation happens automatically, and it was introduced as a VS Code feature.

If she wants to control the behavior, it is configurable through this setting:

```
claudeCode.usePythonEnvironment
```

Versions of Claude Code earlier than 2.1.21 predate this automatic activation, so she should check that her release is 2.1.21 or later.